Cleanup scripts that loop over Managed Agents (beta) resources and call `delete` on each one need a special case for two resource types. Agents cannot be deleted, and session threads cannot be deleted either. The SDKs give both of them a single retirement method, named `archive` in Python and TypeScript and `Archive` in Go. Such a script should be deliberate about which agents it selects, since archiving an agent cannot be reversed.

```
agents            -> archive only
sessions.threads  -> archive only
```